# Extending Claude Code: plugins, connectors and MCP tools in December 2026

Claude Code can be extended with plugins, connectors and MCP servers. Four changes from the 2.1.353 and 2.1.354 releases matter to the people who build or install them.

*Installing* became more direct in the VS Code extension. Version 2.1.353 (December 18, 2026) added `/plugin install <plugin>@<marketplace>` and `/plugin install <plugin> --marketplace <source>`. Either form opens the install step for the named plugin.

*Naming* became stricter. Some connector names are reserved, `workspace` among them. Cloud and Remote Control sessions skipped such connectors at startup, and version 2.1.354 (December 21, 2026) made them skip one when the connector list updates too. A connector with a reserved name has to be renamed before it can be used.

*Loading* was tied to trust on Windows. In version 2.1.354, project agents, commands and `.mcp.json` files that link to a network share were changed to load once the folder is trusted. A team that keeps its `.mcp.json` on a share and links to it from projects falls under this rule.

*Visibility* gained a new option for Mods. An MCP tool is app-only when it carries this marking:

```
_meta.ui.visibility: ["app"]
```

Version 2.1.353 added the option `{ asApp: true }` to `$.mcp.call`, letting a Mod call tools marked this way. Those tools stay hidden from the model.